**Ending a custom span properly around a Claude sessions call**

*I send session events with the beta method `client.beta.sessions.events.send` in the Anthropic TypeScript SDK and want my own OpenTelemetry span around it. Where should `span.end()` go in case the call throws?*

Put it in a `finally` block, which runs whether the call succeeds or throws. Get a tracer with `trace.getTracer`, open the span with `startActiveSpan`, and await the SDK call inside the callback. Below, `client` is your Anthropic client and `session` is an existing session:

```typescript
import { trace } from "@opentelemetry/api";

const tracer = trace.getTracer("my-service");

await tracer.startActiveSpan("summarize_issues", async (span) => {
  try {
    await client.beta.sessions.events.send(session.id, {
      events: [{ type: "user.message", content: [{ type: "text", text: "Summarize the open issues" }] }],
    });
  } finally {
    span.end();
  }
});
```

The `summarize_issues` span then contains the SDK span, which contains the API span.